# Worked example: ending a former member's plugin sharing

Priya built two plugins while she belonged to her company's Claude Team organization and shared them with several colleagues. She has since left. Marcus, an Owner, wants one of them withdrawn.

**What happens first.** Nothing changes for the recipients when Priya leaves. In Claude Team and Enterprise organizations, items that a departed member shared keep working for the people they were shared with.

**How Marcus finds out.** He opens **Organization settings** and goes to the **Inventory** tab of **Plugins & skills**, the list of the organization's plugins and skills and who can use each one. (In the layout that has a **Library** group, the **Plugins** page shows the same list.) A notice there gives the number of former members who still share items.

**How he ends the sharing.**

1. He selects **Review** in the notice.
2. He selects Priya in the list of former members.
3. He selects **Stop sharing** for the plugin he wants withdrawn. Had he wanted to end everything, he could have stopped sharing all of Priya's items at once.
4. He confirms.

Everyone that plugin was shared with loses access right away. Priya's second plugin is untouched and still works for its recipients.

**A second route.** A week later Marcus decides the remaining plugin should go as well. This time he skips the notice and opens the item directly from the **Inventory** tab, which also works from the **Plugins** page. The page for a former member's item offers two actions, **Stop sharing** and **Delete**, and he selects **Delete**.